**What files and write-ups should I expect at the end of the financial-analysis plugin's DCF command?**

The discounted cash flow (DCF) command in anthropics/financial-services calls for three deliverables, two of them spreadsheets. The first is a comps analysis spreadsheet (.xlsx) with the trading multiples of the peer companies. The second is the DCF model (.xlsx), which contains Bear/Base/Bull scenarios, sensitivity tables such as WACC (weighted average cost of capital) versus terminal growth, and a valuation summary with the implied upside or downside. The third is a summary that explains the key valuation drivers, how the comps informed the analysis, and the risks and sensitivities to watch.